**Checking Node.js before upgrading the Agent SDK**

A project running an early Node.js 18 release, one older than 18.14.0, needs a newer Node.js to stay on a supported version when it upgrades the Claude Agent SDK for TypeScript. The lowest supported version moved up from 18.0.0 to 18.14.0, and the SDK release that made the move was 0.3.311.